The `/plugin` command in Claude Code can't be disabled or hidden by any key in the current managed settings schema. The nearest equivalent uses three controls together: an allowlist (`strictKnownMarketplaces`) that names only your marketplace, managed `enabledPlugins` entries for the plugins you supply, and `disableSideloadFlags`, which rejects the `--plugin-dir` flag.

```json
{
  "strictKnownMarketplaces": [
    { "source": "github", "repo": "your-org/your-marketplace" }
  ],
  "enabledPlugins": {
    "code-formatter@your-marketplace": true
  },
  "disableSideloadFlags": true
}
```

The allowlist registers nothing, so the marketplace still needs an `extraKnownMarketplaces` entry.